**Why `costUSD` is an accepted key in Claude Code plugin analytics**

A key like `costUSD` passes because it is camelCase with a single abbreviation no longer than four letters. Keys and Choice members (a Choice being a string given with its list of options) may be lowercase tokens, camelCase or PascalCase, built from letters and `_`, with one number of at most two digits following a lowercase letter; they go out as written. Rejected are other capitalized text, duplicates and `pluginId` in any case. For a Choice's key only lowercase or plain camelCase works, never a respelling of a single-spelling CLI key like `modelId`. Claude Code's `telemetry` mod sets these rules.